# Decision guide: responding to an enforcement action on a Claude Platform user profile

When Anthropic restricts or bans the user profile of one of your end customers on Claude Platform, the profile's `enforcement_actions` list shows the open action. The list is empty when nothing is open. Each entry has `type`, an `id` starting with `enac_`, `reason`, `action`, `opened_at`, and `expires_at`. Two of these, `type` and `expires_at`, tell you which case you're in.

**`type` is `restriction` and `expires_at` has a date.** The action ends by itself at that time. You don't need to stop serving the end customer, and a restriction with an end date might cover only some models.

**`type` is `restriction` and `expires_at` is `null`.** This restriction has no end date. Like any restriction, it limits how Anthropic serves the end customer until it ends, and some of their requests might still succeed.

**`type` is `ban`.** Anthropic has stopped serving the end customer where the ban applies and has no plan to serve them there again. A ban has no end date, and the end customer can't clear it.

**The customer asks what they can do.** The `action` field is defined as what the end customer can do to clear the action, but its value is always `null`, so it gives you no steps to pass along.

**The list is empty and a request was still refused.** Even with an `enforcement_status` of `unrestricted`, the summary value for a profile that shows no open action, Anthropic can refuse a request for a reason that these fields don't show. If you ask Anthropic about it, supply both the request ID and the user profile's ID.